**Wouldn't provenance tracking in Claude for Manufacturing just be a quoting concern? I assumed only the quote skill cared where its numbers came from.**

That assumption is too narrow. Provenance, the record of where a worked-out value came from, is a rule for every handoff contract in the plugin, meaning every defined shape that one skill passes to another. The contracts README explains that the need arises independently in several places: extracted RFQ fields, quote cost lines, cited work orders, recurrence findings and trade study scores. Quote cost lines are only one item on that list. Because the same requirement appears across so many skills, the README states it once as "a contract rule rather than six separate skill rules."